**Note the time you copy new certificate files to a Compose host**

The time of the copy is the reference point for deciding whether a Docker Compose host of a Claude Enterprise MCP tunnel is ready to test, after your supplied server certificate was renewed from a new certificate authority (CA). One of two events must come later than it: creating the host's containers again, or a proxy reload. Every host needs one or the other. The reload appears as `TLS certificate reloaded` in the output of:

```bash
docker compose logs --since 1h mcp-proxy
```